`example_search_users`, the search tool in Anthropic's mcp-builder Python guide (`anthropics/skills`), first checks for an empty user list and returns "No users found matching '<query>'". With results, it branches on the `response_format` input. The JSON branch dumps `total`, `count`, `offset` and `users` with `json.dumps` and `indent=2`. The Markdown branch builds a heading, a count line and one block per user:

```python
if params.response_format == ResponseFormat.MARKDOWN:
    lines = [f"# User Search Results: '{params.query}'", ""]
    lines.append(f"Found {total} users (showing {len(users)})")
    lines.append("")

    for user in users:
        lines.append(f"## {user['name']} ({user['id']})")
```